**Recipe: turn last month's best report into a Managed Agents rubric**

In Claude Managed Agents (beta), the `user.define_outcome` event requires a `rubric`: Markdown criteria that a separate grader uses to score each iteration of the agent's deliverable. Many teams have never written down their standards but do own an example everyone liked. That example is enough to begin.

1. Pick an artifact known to be good, such as the monthly sales export that needed no corrections.
2. Have Claude analyze it.
3. Convert that analysis into rubric lines, one criterion each.
4. Test every line by asking whether it could be graded alone. The grader scores each criterion independently, so a line like "data looks good" gives it nothing firm to check and produces a noisy revision loop. "CSV has a numeric `price` column" is the kind of line to keep.

A result for the sales export might read:

```python
# Starter rubric - tune before relying on it
RUBRIC_MD = """
- Output is a single CSV file with a header row
- CSV has a numeric `price` column
- CSV has a `region` column with no blank cells
- Each row represents one order
- No order ID appears twice
"""
```

**Variation: no example exists.** Work from the task description. Draft 5-10 concrete criteria that cover the artifact's format, its required content and its quality floor, and label the draft as a starter rubric to tune, as the comment above does. A missing rubric is a reason to write one, and the outcome should not be dropped because nobody supplied it.